# Agent or session: which one decides in Claude Managed Agents on Amazon Bedrock?

In the Claude Managed Agents beta on Amazon Bedrock, some settings are written on the agent, while others are settled only when a session starts. Knowing which is which explains most questions about access.

**Written on the agent.** Amazon Bedrock requires every new agent to carry `execution_identity` (`executionIdentity` in the Java and PHP SDKs, `ExecutionIdentity` in C# and Go). It names the IAM role that the agent's sessions run as.

**Open to the session.** A session may name another role, which then replaces the agent's. The sandbox is also a per-session choice. This is the place where the agent toolset, meaning the built-in tools, executes, and it lives in the developer's AWS account or on the developer's machine.

**Shared within a coordinator's session.** Suppose a coordinator agent names role A and one of its subagents names role B. If the coordinator's session names no other role, it runs as A, and so does the subagent. Role B isn't used for that work, because subagents take the session's role.

**Dependent on the session's role.** Amazon Bedrock AgentCore Gateway hands agents their MCP tools, AWS's Web Search Tool among them. Whether a tool is reachable depends on the session's IAM role together with the gateway's own authorization. In the example, role A is the role that counts.

**Separate from all of these.** The role that signs the developer's requests has a different job, and its permissions differ from those that the session's role needs. When writing policies, note that Claude Managed Agents defines its own `bedrock:` IAM actions.